An open-source maintainer publishes a starter kit for pub-quiz hosts: a Claude agent drafts rounds, and a tiny server gets a callback once the agent needs input. The README came from a boilerplate with a "HIPAA" line. A contributor suggests leaving it blank for the callback server, since that seems a separate thing from the agent.

The callback is a Claude Managed Agents webhook, and it is part of Managed Agents. The HIPAA status of Managed Agents is "Not eligible", and it applies to all Managed Agents sub-features. Webhooks therefore share that status, with no exception listed.

The README line can read: "Claude Managed Agents, including webhooks: not eligible for HIPAA." The setup steps should also say that webhooks are in beta on every model and require the beta header `managed-agents-2026-04-01`.